**Q: Someone on my team mentioned an "AI Fluency for builders" course on Claude Academy. I'm a product designer, not an engineer. Is it meant for me, and how long is the first lesson?**

Yes, designers are named in its audience. "AI Fluency for builders" is a Claude Academy course for builders, a term it uses for product people, designers and makers.

The opening lesson is titled "Welcome to AI Fluency for builders" and is listed at 15 minutes. It includes a 4-minute introductory video that introduces builders to the course, explains what AI Fluency means in practice and previews the 4D Framework (Delegation, Description, Discernment, Diligence) that anchors the later lessons.